**Does text from Claude carry any sign that an AI wrote it?**

*I'm new to the Claude API. If I generate product descriptions with it, is the output marked somehow, or is it just ordinary text?*

It is marked when the model is a supported one. Text generated by supported Claude models carries Anthropic's text watermark, which marks the output as AI-generated content. Your product descriptions keep their meaning, quality and readability, because the watermark changes none of those.

The word "supported" matters, since coverage is defined by model and platform. To confirm your setup, check Anthropic's support article "How Claude marks AI-generated content" at https://support.claude.com/en/articles/16266773-how-claude-marks-ai-generated-content, which lists the models and platforms that the watermark covers.